**Q: How much can binder-gauntlet's computed descriptors tell me about solubility or stability?**

They can raise a warning and cannot give an all-clear. Anthropic's binder-gauntlet skill, which designs and checks de novo miniprotein binders, has Claude state this limit in the design dossier using language from `references/honest-limits.md`: "Solubility, expression, aggregation, stability and protease resistance are measured properties; the descriptors here flag risks and cannot clear them." All five properties are treated the same way. A flag from a computational descriptor points to a risk. A design with no flag has still not been shown to be soluble, to express, to avoid aggregation, to be stable or to resist proteases, because those answers come from measurement.